Every night an online retailer submits thousands of support conversations to Claude Sonnet 5.6 through the Message Batches API for follow-up drafts. The job rebuilds each system prompt and includes the saved thinking blocks. The developer counts on rejected items to flag any conversation whose history no longer matches, but no rejections arrive.

Ordinarily, Claude Sonnet 5.6 returns a 400 error when a request fails the prefix check, the comparison of `system`, `tools`, and earlier messages with what preceded a thinking block when it was produced. The Message Batches API is an exception to those per-model results. A batch item that leaves `prefix_mismatch_behavior` (a beta setting under the header `thinking-binding-controls-2026-08-01`) unset gets no error, and the API can drop the failing blocks. A clean batch therefore doesn't show that the thinking was valid. Sending each conversation's original system prompt unchanged removes this cause of failure.